At a game studio, several longtime Claude users never appear in an internal report of saved instructions. All of them had personal accounts before joining the studio's organization.

The Compliance API endpoint `GET /v1/compliance/organizations/{org_uuid}/user_preferences` (beta, Claude Enterprise only) withholds both `conversation_preferences` and `cowork_global_instructions` for a member who did any of these:

- Chose to start fresh in a domain claim, which asks people either to move their personal account's data into an organization or to begin without it.
- Let a domain claim's response deadline pass.
- Began moving personal account data into an organization before September 1, 2026 (UTC). This applies whether or not a domain claim was involved, and even if the move never completed.

The studio's own history may not explain every gap. The claim or move can involve any organization, including one outside the studio's parent organization.